Claude's effort parameter has three things under its control: the amount of thinking the model does, how much it calls tools, and how much it verifies its own work. A lower level usually brings down the cost per task, and tasks often complete faster. Neither gain is guaranteed, and accuracy is what gets traded away. The size of that loss depends on two variables, the task being run and the Claude model running it, so measure it on your own workload.